Model choice, effort and thinking are Claude API latency levers that change which model reasons or how much it reasons. Together they set the application's intelligence ceiling, meaning the hardest problem it can still handle. A smaller model or a lower effort may pass every task in an eval and still fail a harder request that shows up later. For that reason, adjust them after the levers that leave the model alone, such as prompt caching or making fewer round trips. Fast mode is the exception, since it serves the same Opus 5.5, just faster.